`thinking` and `redacted_thinking` blocks hold the reasoning that led Claude to a tool call, and a Claude API application sends them back, unchanged and in order, with the tool result. Within that tool loop, which is one assistant turn however many requests it takes, thinking from earlier requests stays in the context. The rule is the same on every model, from Claude Opus 4.6 to Claude Fable 5.2. The retained thinking is billed as input. This guarantee concerns the current turn; which thinking blocks from previous turns a model keeps is governed by separate rules.